**Names and links in Cyber Verification Program evidence**

Cyber Verification Program (CVP) applicants, who are security professionals asking Anthropic for access to Claude models with adjusted cyber safeguards, should run two checks on their evidence before submitting. First, the name on each piece of evidence should match the organization or person that Anthropic is verifying. Second, every link should work and be publicly visible. The link check covers bug bounty profiles as well.